Attaching a memory store to a self-hosted scheduled deployment in Claude Managed Agents (beta) is an API or SDK job. The combination is supported, as long as an SDK worker is used for the `memory_store` resource. A developer who looks for the option in the graphical interface will not find it, because memory stores for self-hosted environments are missing from the Console deployment form.